`tool_search` is a meta-tool, meaning a tool for finding other tools, in the client-side pattern shown by the Claude Cookbook recipe "Tool search with embeddings" (November 24, 2025). The recipe is written in Python and sets its model to `claude-sonnet-5-5`. In this design, Claude calls `tool_search` whenever it lacks a capability for the task, gets the matching tools back in the result, and can start using those discovered tools right away.